The Models overview for Claude Platform is the place to compare model tiers when selecting a Claude model for a multilingual application. The goal of that comparison is to balance three things: multilingual quality, cost and latency. Since multilingual support is available on every Claude model, the question is which tier gives a suitable trade-off for the application, not which tier can handle other languages at all.